After a week of automated reviews, a junior developer named Wen notices that her payment-form pull request came back with no comments. She asks her mentor whether a silent review means the code is free of bugs and she can skip her own read-through.

It does not. The review came from Code Review, one of the agents in Claude Ship, the set of GitHub pull request agents on Team and Enterprise plans that also includes PR Steward and Claude Approvals (both in public beta). Claude Ship uses AI and may miss bugs, security vulnerabilities, or other issues. An empty result shows only that nothing was flagged.

Wen should still read and test her change. If the team wants a person to look at every change before it lands, GitHub branch protection can require the approvals they want before anything merges.